A board-game publisher replaces missing pieces, answers rules questions and chases late preorders. Since Claude started sorting these messages, the community manager has judged the mood by skimming forum posts, a method that favors whoever complains loudest.

Customer satisfaction (CSAT) scores give the publisher a measurable criterion. They reflect overall customer happiness with the support process and are often gathered through post-interaction surveys. Effective routing contributes to higher satisfaction, so CSAT belongs among the success criteria for a Claude ticket router, and it is useful regardless of whether an LLM is involved.

The developer arranges for a short survey to go out after each support interaction and reports the results regularly. The goal is a CSAT score of 90 percent or higher. Top performers often reach at least 95 percent, which the team can adopt as a further goal.